A network engineer for an online bookstore filters traffic by source address. She wants to know where requests originate when a shopper asks Claude to carry out a task on the store through an Anthropic-hosted browser, and she has started collecting addresses from her logs one at a time.

Anthropic publishes the addresses, so she can stop collecting them. Traffic from agentic browser use, where some Claude products (including Claude Duet) operate a hosted browser at a user's direction, comes from the IP addresses published at:

```
https://claude.com/.well-known/sail
```

The relevant entries are listed under Claude-Agent, the same name as the token that these browsers add to their User-Agent header. These addresses may change over time, so a copy taken today may not stay accurate. Anthropic recommends updating rules from the file automatically instead of hardcoding the addresses.